Owen, a developer at a travel agency, is writing the loop for a Rust chatbot: send the question, run whatever tools are requested, return the results, repeat. He notices that nothing ends the loop if requests for tools keep arriving.

The Rust version of the Model Context Protocol (MCP) tutorial "Build an MCP client" (docs version 2026-07-28) handles this with a constant in `src/main.rs`:

```rust
const MAX_TOOL_TURNS: usize = 10;
```

`MAX_TOOL_TURNS` bounds how many rounds of tool calls one query may take, and the tutorial sets it to 10. The limit is counted per query.

Owen should keep it distinct from the tutorial's two other limits. `MAX_TOKENS`, set to 10000, caps thinking and reply together. `REQUEST_TIMEOUT`, set to 120 seconds, applies to each request sent to the Messages API.